Outbound order A, B, HTTP client; inbound order B, A, SDK: that is the route of one attempt when two hooks, A and B, are registered in that sequence on an Anthropic SDK client. The reversal follows from how the hooks are connected. A forwards to B because B is A's next handler. B has no hook after it, so its next handler sends the request through the HTTP client. Each response returns to whichever function forwarded the request. This arrangement is the SDK's middleware chain.